# Claude Code 2.1.334: Five Changes Compared by Their Conditions

Several changes in Claude Code 2.1.334 apply only in certain windows, plans or providers. The table sets five of them side by side. "New look" is the name Anthropic's changelog uses for an appearance of the VS Code panel that some improvements are limited to.

| Change | Where | Conditions |
|---|---|---|
| Diffs open beside the conversation and no longer hide the request | VS Code | Claude is alone in a local window of its own, 800 px or wider |
| Long conversations finish loading faster | VS Code | Remote window (SSH, WSL, containers), Pro or Max plan, no mods installed |
| Application inference profile ARNs appear as a model family or a short ID | VS Code model menu | New look, on Amazon Bedrock |
| The cap on grouped sessions rose from 1,000 to 10,000 | VS Code | Counted per project |
| A Git providers setting limits linked GitHub accounts | Claude Code on the web | Team and Enterprise Owners; off by default |

The first two rows cover opposite kinds of window: the diff placement is described for local windows, and the loading improvement for remote ones.

The Bedrock change shortens what the menu displays without discarding it. An ARN is an Amazon Resource Name, and the full ARN stays available in the tooltip.

The grouping change came with a notice, which is shown when adding to a group would exceed the limit.

The Git providers setting covers both GitHub organizations and personal accounts, and it decides which of them can be linked to the Owner's organization.